# When does "we'll pay for it ourselves" rescue a refused request?

In linked billing, a beta feature of the Claude API, an app can charge a request to a customer's Claude organization or pay for it itself. Absorbing the cost fixes some refusals and not others.

**It is the fix for billable code execution features.** A request that uses them while billing a customer returns `400 invalid_request_error` with no error code. Send it as the app's operator service account, billed to you.

**It is the fix inside Message Batches.** A batched request that bills a customer ends as an `errored` result with `invalid_request_error`, so send it billed to you. Use the operator service account for the endpoint, since a customer's access token is refused there with a `403 permission_error`.

**It requires the right credential.** Changing only the payer on a request made with a customer's access token fails:

```json
"billing_policy": { "bill_to": "self" }
```

With that token, this setting returns `400 invalid_request_error` and no error code. Requests that you pay for are sent as the operator service account.

**It does nothing for 429 `enforced_spend_limit_reached`.** Your organization has reached its usage tier's monthly spend cap, and resending doesn't help even with you as the payer. Request a higher monthly spend cap, or wait until the next month begins (UTC).

**It isn't available if Anthropic has limited your organization to billing customers.** Such an organization can't pay for requests, so the first two fixes don't work for it. It also can't use Message Batches: creating a batch returns a `403 permission_error` with no error code.